**Q: My Ruby code from late 2025 sends the structured outputs format in `output_format`. A colleague says that's the old place for it. Is that true?**

Your colleague is right. The Anthropic Ruby SDK first added support for the structured outputs beta in version 1.15.0 on 2025-11-14. Version 1.17.0, released on 2026-01-29, then added support for Structured Outputs in the Messages API and migrated to sending the message format in `output_config` rather than `output_format`. Code written against the 1.15.0 beta comes from before that migration. When you work with 1.17.0 or later, `output_config` is the name to look for, and `output_format` is the one that the migration moved away from.